Block entries constrain what a Claude Tag credential may list in `allowed_hosts`. If a host or wildcard overlaps a block entry for port 443, the Claude Tag API (beta, Claude Enterprise organizations only) refuses it. The check spans all of your Bundles, not only the one that holds the credential, and an overlap limited to some methods or paths still counts. Hosts that no credential can reach, such as one of Anthropic's own, are refused as well.